The BioRender connector takes three steps for an individual Claude user to set up. First, the user opens BioRender in Claude's connectors directory. Second, the user connects it to Claude. Third, the user follows the instructions to authenticate with their BioRender account, which must be active. In some workplaces an admin needs to turn BioRender on before this will work.